**Finding working Zoom OAuth code**

Developers who want complete code for Zoom authentication can start from a minimal version of either Server-to-Server or User OAuth, then move to a production version: Redis caching for the former, MySQL with encryption for the latter. Code also exists for the device authorization flow, for PKCE in SPAs (single-page apps) and mobile apps, and for middleware that refreshes tokens automatically. These seven samples are collected in `examples/`, a folder of the `zoom-oauth` skill that ships with the partner-built Zoom plugin in Anthropic's knowledge-work-plugins repository.